A community manager at a marketing software firm keeps forwarding the same request from users, who want a particular AI model added, and he needs an example of a company that listened. Clay is one. The sales outreach platform lets users choose their preferred model, and Anthropic's case study credits Clay's user community of AI enthusiasts with a crucial role in getting Claude models added. The demand was described as overwhelming. "Users were begging us to implement Claude," said Software Engineer Adam Eldefrawy. Yash Tekriwal, Clay's Head of Education, put a rough size on it: "Hundreds of customers asked us when we were going to add the models."